A consultant spends his mornings drafting reports with Claude and plans to spend his afternoons building client mockups in Claude Design. Before a busy week, he wonders whether the design work has its own allowance or draws on the one he uses for writing.

It draws on the same one. Anthropic announced on June 17, 2026 that "Claude Design now shares usage limits with the rest of your work in Claude." A usage limit is the cap on how much a person can use Claude.

For his planning, this means treating the week's report drafting and mockup work as drawing on shared limits. Usage in Claude Design counts toward the limits that cover his other work in Claude. At the time of that announcement, Claude Design was in beta on paid plans.